**Q: Now that a 1M-token context window exists, I assume LG CNS dropped its habit of passing files between Claude Code stages?**

No. LG CNS still treats task decomposition and context chaining (storing each stage's output as files for the next stage) as core strategy. At enterprise scale, according to Anthropic's case study, maintaining context taxonomy and output consistency matters more than raw context length.

The file-mediated approach did begin as a workaround. Before the 1M-token context window and memory features arrived, the team's hardest engineering problem was preventing quality degradation as context accumulated. LG CNS designed two patterns in response: persistent file-based memory, and multi-agent coordination through file handoffs. The case study says these anticipated capabilities that Anthropic later shipped natively.